A day-by-day token count for a Claude Platform workspace comes from a usage query with `time_bucket_width="1d"`, the workspace's `wrkspc_` ID in `workspace_ids`, and `group_by=["workspace_id"]`. In the Anthropic Python SDK, those arguments go to `client.beta.organization.analytics.usage.list`, which calls the Usage and Cost Analytics API from the SDK's `beta` namespace.

```python
import anthropic

client = anthropic.Anthropic()

rows = client.beta.organization.analytics.usage.list(
    starting_at="2026-09-01T00:00:00Z",
    ending_at="2026-09-08T00:00:00Z",
    time_bucket_width="1d",
    workspace_ids=["wrkspc_01JwQvzr7rXLA5AGx3HKfFUJ"],
    group_by=["workspace_id"],
)

for row in rows:
    print(row.group.workspace_id, row.starting_at, row.usage.total_tokens)
```

Iterating over the result yields rows in which `row.usage.total_tokens` holds the token total, `row.group.workspace_id` names the workspace, and `row.starting_at` gives the row's start time.